**Worked example: from a contact list to a tested newsletter in Brevo**

Suppose a small shop is moving its mailing list to Brevo and wants to send a newsletter afterward. Three skills from Brevo Skills – Automations.app, a plugin in the Claude marketplace, match the stages of that job as the plugin's listing describes them.

**Stage 1: move the contacts.** The shop starts with `brevo-contacts-and-consent`, whose purpose is to prepare a contact import or migration for Brevo. The skill validates attribute mappings, the pairing of the old list's fields with contact attributes in Brevo. It also preserves blocklists and channel consent, that is, consent recorded per messaging channel.

**Stage 2: write the newsletter.** Next comes `brevo-campaign-drafts`, which handles either an email campaign or a newsletter. The shop's draft would include:

1. audience criteria
2. a subject
3. preview text
4. merge fallbacks, the substitute text used when a personalized field is empty
5. a pre-send review

**Stage 3: compare two versions.** The shop cannot decide between two versions of the email, so it turns to `brevo-ab-testing`. That skill designs A/B tests, or comparisons of variants, for Brevo email campaigns and picks success measures appropriate to the test. If the results turn out to be noisy, the skill is described as avoiding the declaration of a winner from such data.

At the end the shop has a prepared migration, a newsletter draft with its pre-send review, and a test design with chosen measures.